An unattended cleanup job that Olga runs with `claude -p` hits a permission prompt over a risky delete. Nobody is present to work out which command caused it or how to rewrite it.

Claude Code 2.1.277 (September 18, 2026) improved the dangerous-rm permission prompt for this situation. The prompt began naming the flagged `rm` command and suggesting a `${VAR:?}` guard, so that headless runs, those started with `-p`, can recover.

The guard is shell syntax that stops with an error when the variable is unset or empty. With a variable called `BUILD_DIR`, a guarded delete looks like this:

```bash
rm -rf "${BUILD_DIR:?}/cache"
```

Olga can apply the same pattern in her own cleanup scripts, and check with `claude --version` that the job's machine runs 2.1.277 or later.